**I'm trying to work out how fresh the Zoom plugin's check of the Virtual Agent samples is. I assumed the Android and iOS repos were at different points in time when they were looked at. Is that so?**

No. The latest commits seen in both repositories carried the same date, 2024-10-16. The samples-validation reference in the virtual-agent skill of the Zoom plugin (partner-built, in anthropics/knowledge-work-plugins) records them this way:

- zoom/virtual-assistant-android-sample was at `faab2b6`, with a commit message that references the `OpenUrl` deprecation.
- zoom/virtual-assistant-iOS-sample was at `dd31e95`, with a commit message that references an update to the URL opening method.

Both messages concern how URLs get opened. These were the latest commits observed during validation, so they describe the state of the samples at that time.